**`--runs` and `--concurrency` in `claude plugin eval`**

`--runs <n>` sets how many times `claude plugin eval` runs each case in each arm, an arm being the set of runs with the plugin or the set without it. Its default is the case's own `runs` value, else 3. `-j, --concurrency <n>` sets the number of agent sessions running at once, from 1 to 8, defaulting to `1`. Those sessions share your rate limit. The command requires Claude Code v2.1.269 or later.

```bash
claude plugin eval --runs 5 -j 4
```